**My guess is that Anthropic's CI team version-controls the instructions for its on-call Claude just like code. Am I right?**

You are. Sachin Malhotra, an engineer on Anthropic's Continuous Integration (CI) team, wrote on August 18, 2026 that the standing instructions for the on-call agent, which is built on Claude Tag, are markdown files written as skills and committed in a GitHub repository. Keeping them there lets multiple teammates iterate on them and lets the team manage changes the same way it does for code. The repository holds key information such as routing instructions, policies and a log of lessons learned, which is part of a self-improvement loop. Per-turn instructions during an incident are given separately, through Claude Tag in Slack.